`IChatMsgInfo` is the Zoom Meeting SDK object that describes a chat message. `GetSenderUserId()` returns the sender's ID as an unsigned int, `GetSenderDisplayName()` gives the sender's display name, `GetContent()` gives the message text, and `GetChatMessageType()` returns an `SDKChatMessageType`. The Windows chat example in the Zoom plugin for Claude reads all four from an `IChatMsgInfo*` named `chatMsg`:

```cpp
unsigned int senderId = chatMsg->GetSenderUserId();
const zchar_t* senderName = chatMsg->GetSenderDisplayName();
const zchar_t* msgContent = chatMsg->GetContent();
SDKChatMessageType msgType = chatMsg->GetChatMessageType();
```